Reviewing a teammate's pull request for a Windows podcast studio app, Grace notices that the code ignores what the recording calls return. She wants to know how the app should tell whether a request to pause or stop actually worked.

The app is built on the Zoom Video SDK. On the SDK's recording helper, `IZoomVideoSDKRecordingHelper`, the methods `canStartRecording()`, `startCloudRecording()`, `stopCloudRecording()`, `pauseCloudRecording()` and `resumeCloudRecording()` each return a `ZoomVideoSDKErrors` value. Success is checked by comparing that value with `ZoomVideoSDKErrors_Success`.

The Windows cloud recording example in the partner-built Zoom plugin, in Anthropic's knowledge-work-plugins repository, uses the same pattern for all five:

```cpp
ZoomVideoSDKErrors err = m_recordingHelper->pauseCloudRecording();
if (err == ZoomVideoSDKErrors_Success) {
    std::cout << "Recording paused" << std::endl;
    return true;
}
return false;
```

Even `canStartRecording()`, whose name reads like a yes-or-no question, returns this error type, so Grace should ask for the explicit comparison there as well.